While reviewing process logs from company Macs, a security analyst notices that Claude Desktop launches Apple's system copy of the secure shell program. Staff have a different build first on their search path, and no network connection accompanies the launch. She wants to know whether to raise an alert.

This is normal for SSH remote sessions on a Mac. While `sshClientPath`, the setting that pins a specific `ssh` program, is unset, Claude Desktop runs `/usr/bin/ssh` to read the user's SSH configuration, without making a connection. The app still runs the first `ssh` on the `PATH` by default. `/usr/bin/ssh` can appear for other reasons too: it runs commands, file transfers, and terminals when the first `ssh` is a script, and in Claude Desktop 2.9939.2 or later it connects when macOS denies the first `ssh` local network access.